Whether the intervention is a device or a drug changes one of the five parts of a draft protocol's background: subsection C is a Device Background for devices and a Drug Background for drugs or biologics. The other four cover the disease overview (A), current standard of care (B), rationale for the intervention (D) and similar trials with lessons learned (E). Claude takes its citations and NCT trial numbers from Step 1 research. This layout is Section 2.2 in the clinical-trial-protocol skill of the anthropics/healthcare repository.